`KeyMetadata.Arn` is the field in the `aws kms create-key` output that holds the ARN of a new key for customer-managed encryption keys (CMEK) on Claude Platform on AWS. If you used the AWS KMS console instead, open the key under **Customer managed keys** to copy the same value. Pass it to whoever adds the key in the Claude Console. An alias such as `anthropic-cmek` works as a label, but Anthropic rejects alias ARNs, and it rejects multi-Region keys too.